**Response schema plus a strict tool in one Claude API request. Tool call first, or JSON first?**

Either can arrive, so don't hard-code an assumption. When a request combines JSON outputs (`output_config.format`, which sets the format of the response) with strict tool use (`strict: true` on a tool, which validates tool names and inputs), a supported model such as `claude-opus-5-6` has two possible moves. It might call the tool first, which you receive as a `tool_use` block. It might instead respond with the schema-following JSON, which you receive as a `text` block. Have your code read the type of each block and branch on it: treat `tool_use` as a tool call, and parse `text` as the JSON answer.